A C# developer at a cruise line handles requests from department heads who want Claude in their Slack channels. A manager has just signed off on the shore excursions channel, and the developer needs to know what approval requires in code.

With the Claude Tag API (beta, Claude Enterprise organizations only), approving a channel is a two-step job. First, set up the channel with `enabled` set to `true`. The C# and Go SDKs spell this field `Enabled`. If the channel was set up earlier, its other settings survive. Second, right after the setup, attach every Bundle that the channel needs. A Bundle is a named set of access, and attaching it at once means that Claude has its tools in the channel's first session. The developer should put both steps in the same approval routine rather than leaving the second for later.